**Keeping up with intellectual property deadlines**

Registrations, renewals, maintenance fees and use declarations are tracked in Claude for Legal with `/ip-legal:portfolio`, the command for the IP Portfolio Tracker. A deadline report drawn from the IP portfolio register arrives on a schedule, and the scheduled agent that generates it is the IP Renewal Watcher. Both are named agents in the `ip-legal` plugin of Anthropic's anthropics/claude-for-legal repository.